**How do I change a teammate's role in our organization without clicking through a UI?**

I run our team's Anthropic account and would like to script role changes, for example when someone moves into an engineering job. Is there an API call for that?

**Answer:** Yes. The Claude API has an Update User endpoint, `POST /v1/organizations/users/{user_id}`, whose job is to update a member's organization role. You put the member's ID in the URL path and send the new role in a JSON body, such as `{"role": "developer"}`. The roles it accepts depend on your organization type: Console and API organizations have one set, and Claude Enterprise organizations have another. In Console and API organizations, the `admin` role cannot be assigned through the API, so a script can't promote someone to admin this way.